Performance that prior models reached at `xhigh` is often exceeded by Claude Fable 5 at lower settings. That makes `medium` or `low` a sound choice for routine work, for tasks that finish but run longer than they need to, and for a quicker, more interactive way of working. Most tasks start at the default of `high`, with `xhigh` kept for workloads most sensitive to capability. Both of those levels need a large `max_tokens`, because it caps thinking and response text together. These levels belong to the effort parameter, the model's primary intelligence, latency and cost control.